**Exposed keys on your own workers**

Workers that you run yourself for self-hosted Claude Managed Agents have two exposure cases to fix, both possible before an upgrade:

- **Server API key in an environment variable:** Agents can read it. Remove it from the worker first. Then replace that key and your environment keys.
- **The `srt` sandboxing script:** Sandbox code could read the environment key. Set up the script and its policy again from the documentation in the new release's archive, and then replace the environment key.